To get a schedule for human engineers out of Claude Opus 5.6, the prompt should do two things: ask for a timeline, and name who will do the work. Without that guidance, a rollout plan might arrive with no timeline or waiting periods in it. An estimate for an assigned task would also typically reflect the model doing the job, because that is the usual assumption behind Claude Opus 5.6's time estimates.